Behind a `deployment.paused` webhook in Claude Managed Agents there are two possible causes. One is a request to pause the scheduled deployment. The other is an automatic pause after a scheduled run fails with a non-recoverable error, such as an archived subagent or an environment that is archived or missing. Recoverable failures do not auto-pause the deployment, and rate limits belong to that recoverable group. When the deployment is later unpaused, `deployment.unpaused` fires and the schedule resumes.